Some AWS environments accept AWS KMS access only from particular IP addresses. Where a rule of that kind is in place, it needs attention ahead of setting up Claude's customer-managed encryption keys (CMEK), the feature that lets Claude Platform or Claude Enterprise use a customer's key. The entries that the rule has to allow are Anthropic's outbound IP addresses.